**What can I still edit on an external key that's already in use?**

*One of our workspaces points at our external key config. Which fields can I change now?*

Only `display_name`. With the Claude API's Update External Key endpoint (`POST /v1/organizations/external_keys/{external_key_id}`), the display name is always editable, whether or not a workspace uses the config. The other two body parameters, `geo` (the data residency geo) and `provider_config` (the KMS provider identity and auth coordinates), cannot be changed once any workspace references the config. A single referencing workspace is enough to lock both. Google Cloud keys carry a stricter rule: their provider and `key_name` can never be changed.